**I figured Claude Sonnet 5.5 only needs to search when it's unsure. Should my system prompt say "search if uncertain"?**

A good instruction covers the confident case too. Claude Sonnet 5.5 sometimes answers from training knowledge when a search would catch details that have since changed. If the model has a search tool, add this to the system prompt:

```text
Use the search tool to check specifics that may have changed since your training, such as what is allowed, required, or charged, even when you feel confident. For researched work such as a report or a comparison, gather current sources rather than writing from your training knowledge.
```

The first sentence targets facts that change, and the second covers researched work. Also remove any prompt language that discourages tool use, such as "minimize tool calls."